An admin at an industrial robotics company is preparing to turn on added safeguards for an internal engineering assistant built on Claude. She knows the company must declare that it handles no health data and goes looking for a form to email.

For Enterprise Frontier Safeguards (EFS, in beta) on Claude Platform, that declaration happens in the Verification Portal at portal.anthropic.com. There the company confirms which of its organizations don't process protected health information (PHI), and Anthropic stores a record of the confirmation, called the no-PHI record. The confirmation is usually part of creating an organization in the portal or linking one there. She should treat those two actions as likely to produce the record and check, before either, that the organization in question really processes no PHI.